**Capping a pause at five minutes**

Aisha runs a support bot for a freight company. It sometimes idles while a carrier's system looks up a shipment, and she wants no single pause to last longer than five minutes while a customer sits in the chat.

The wait tool in the Claude beta Messages API, which the model calls when it has nothing to do until a running tool call has a result, takes an optional `max_wait_seconds`. It sets the longest that one wait may last, in seconds, from 1 to 86400:

```json
{"type": "wait_20261101", "name": "wait", "max_wait_seconds": 300}
```

The model is told this limit, but the API does not enforce it. Aisha's code has to end the wait. It runs a timer and, if no result is ready after 300 seconds, sends the next request anyway, answering the `wait` call with a `tool_result`.